An admin looking for one switch that disables members' own claude.ai connectors in Claude Tag channels won't find it. Claude Tag is Claude working in Slack, and a member who permits it can have their requests in a channel served by their connectors, with the full reach of their own account. The control that does work operates per connector: blocking one for the organization carries over to channels, and that happens under Organization settings › Connectors. Where protected health information (PHI) is handled, whatever remains unblocked has to be kept PHI-free.